While debugging a load balancer, site reliability engineer Hana spots a colleague's email fragment inside a logged URL, next to a long opaque token. Both came from admins querying developer spend.

This is expected with the Claude apps gateway admin API. The parameters `q=`, `user_ids[]=`, and `page=`, along with `actor_ids[]=` on the cost report (`GET /v1/organizations/analytics/cost`), are sent in GET query strings. Any proxy or load balancer that fronts the gateway captures them in its access logs.

The long token deserves attention too. A `page=` value is a pagination cursor, and it contains the last row's identifying values encoded as base64url.

If an organization's policy on personally identifiable information (PII) in logs is strict, the fix belongs at the proxy or load balancer: scrub these four parameters there.